A gym chain's operations director has a long renewal proposal from the company that runs its membership system. He doesn't want to retype figures from it, and he can't say offhand whether the new price is reasonable.

Two tips in the `/vendor-review` skill, part of Anthropic's Operations plugin (repository anthropics/knowledge-work-plugins), apply here. The first is to upload the proposal: the skill says it can extract pricing, terms and SLAs (service-level agreements) from vendor documents. The second is to include current spend. For renewals, knowing what is paid now helps evaluate price changes.

The director therefore runs `/vendor-review`, uploads the proposal document, says that this is a renewal decision, and adds the amount that the chain currently pays. The upload supplies the proposed pricing and terms, and the current spend gives a figure to measure the change against.